# Help desk script: sign-in questions after Claude Desktop v4.16336.0

The following exchanges cover calls that the release of 2026-11-03 can prompt.

**Caller:** "My SSH session from Windows asked for two push approvals."
**Agent:** "That is expected in a third-party (3P) deployment. Since this version, an SSH connection from Windows over OpenSSH signs in at least twice, and a one-time code or push is requested each time. The sign-ins stay open, so if the host caps logins per user, the cap has to leave room for them. The dialog also offers Remember password, an option that can be turned off."

**Caller:** "The built-in browser logged me out of claude.ai."
**Agent:** "You probably imported claude.ai cookies from another browser. The update removed claude.ai from the sites that support cookie import, and anyone who had imported it was signed out in the built-in browser at the next launch."

**Caller:** "The log has a warning about my Claude Console organization."
**Agent:** "In 3P deployments, this version began warning in the app's log and diagnostic report when the organization of a Claude Console sign-in is missing from the device profile's `forceLoginOrgUUID` list. The release notes said that a coming release would allow only listed organizations. An administrator should add your Console organization's ID to that list."

**Caller:** "How do I get the report to you? The Send to Anthropic button is gone."
**Agent:** "It was removed from the diagnostic report in 3P deployments. Open Help > Troubleshooting > Generate Diagnostic Report, export the report to a file, and share that file."